`wss://rtms.zoom.us/ws` is the RTMS WebSocket address used in the quick-overview code of the Zoom plugin's guide "Retrieve Meeting Details and Subscribe to Events". The code connects with the Node `ws` package and sends two headers: `Authorization` with a Bearer access token and `X-Zoom-Session-ID` with the session ID. For the comprehensive implementation, the guide refers readers to `rtms/examples/rtms-bot.md`.

```javascript
const WebSocket = require('ws');

const ws = new WebSocket('wss://rtms.zoom.us/ws', {
  headers: {
    'Authorization': `Bearer ${token}`,
    'X-Zoom-Session-ID': sessionID
  }
});
```